`result.error.type` gives the cause when a dynamic workflow run in Claude Managed Agents (beta) ends in an error:

- `thread_limit_error`: the run went over the server's limit on threads over its life.
- `timeout_error`: the run outlived its lifetime.
- `unknown_error`: after starting, the run went over one of the server's other workflow limits.
- `program_error`: the workflow was found to break a rule for workflows that is not a limit.

A `workflow_run.error` event comes before the end in the `unknown_error` and `program_error` cases.